The head of a security operations team has trialled two automation products. One was powerful, but only his engineers could work it. The other was easy for analysts and fell short once a process ran to many steps. He wonders whether this choice is unavoidable.

Anthropic's case study on Tines, a workflow orchestration and automation platform, describes this same problem. It says traditional automation tools leave security and IT teams with an "impossible trade-off": powerful platforms that require engineering expertise, or simple tools that can't handle complex, multi-step security operations. According to the case study, Tines eliminates the trade-off by combining no- and low-code simplicity with enterprise-grade power, security and flexibility. Tines uses Claude in Amazon Bedrock to help make complex automation accessible to non-technical users.